An engineer named Tomasz builds a desktop MCP client that shows users a menu of things their agent can watch, such as new emails or incidents. He fills the menu once at startup, so it goes stale when a server loads a plugin. His client now receives a message saying that the server's offerings changed, and he wonders what to do with it.

That message is `notifications/events/list_changed`, defined by the MCP Events extension (SEP-3415, Final, created 2026-10-05). On receiving it, the client SHOULD call `events/list` again and refresh its registry of event types, which is its local record of each type's name, description, delivery modes and schemas. If the response contains `nextCursor`, more pages are available.

Tomasz can follow the pattern that MCP already uses for tools and resources, because the behavior is consistent with `notifications/tools/list_changed` and `notifications/resources/list_changed`.